A man who sells cycling gear online wants his sales, leads and ad results on one screen.

The default output of the growth-pulse skill in Anthropic's Small Business plugin is a visual artifact, an HTML page in the house style. Each of the five views (channel trend, funnel conversion, campaign return, product performance, customer sentiment) gets a panel. Revenue trend, cost per lead and win rate appear as stat tiles with their comparison as the context line. Campaign return and product performance are tables with tabular-nums spend and revenue columns. Each view's status becomes a pill reading good, warn or critical, or n/a in plain text. The three actions, ranked, close the page in their own panel. If his stored preference is "Best for skill," he also gets the visual artifact, because five views compare best side by side on one screen.